A variant whose model fails to regenerate does not halt a design exploration: its row gets `regeneration_failed` and the remaining variants continue. A quote line in the same position is handled differently and drops to C2, a model built fresh from the customer's drawing. Either way the failing feature and its cause are reported. The next step reads back bodies, bounding box and volume, and `rfq-to-quote` path B compares every changed dimension with the drawing value it came from. Steps 4 and 5 of `adapt-prior-model.md` in Claude for Manufacturing set this out.